**`JsonOutputFormat` and `OutputConfig`: two Rust types around one schema**

`JsonOutputFormat` and `OutputConfig` carry a plain JSON schema into a Claude request in the Rust SDK. `JsonOutputFormat::new()` receives the schema as a `serde_json` value. `OutputConfig::new().format(format)` then wraps the result, and the request builder accepts that wrapper in `.output_config(...)`. Together they enable structured outputs, which make Claude's response follow the schema.

```rust
let format = JsonOutputFormat::new(json!({
    "type": "object",
    "properties": {
        "title": { "type": "string" },
        "in_stock": { "type": "boolean" },
    },
    "required": ["title", "in_stock"],
    "additionalProperties": false,
}));
let config = OutputConfig::new().format(format);
```

Every object in the schema needs `additionalProperties` set to `false`.